Before a maintenance window, Jonas wants to know how long a stop of the self-hosted Agent Proxy will take and whether requests from Claude Code sessions get cut off midway.

The proxy shuts down gracefully on `SIGTERM`, `SIGINT`, or `SIGHUP`. Requests already in flight get up to 15 seconds to finish, and the process exits within about 25 seconds.

An installed request hook can lengthen the wait. The proxy then waits up to the hook's timeout plus 5 seconds, when that is longer than the usual 15. A hook with a 20-second timeout therefore allows up to 25 seconds for requests to finish. In a systemd unit, Jonas raises `TimeoutStopSec` to the hook's timeout plus 15 seconds whenever that total is more than 30 seconds.